`otlp_endpoint` is a key in the per-user JSON that a bootstrap endpoint returns to the Claude for Office add-in. It holds the base HTTPS URL of an OpenTelemetry collector that the admin operates. The add-in appends `/v1/traces` and posts OTLP/HTTP, and the collector must allow CORS from the add-in origin, `https://pivot.claude.ai`. The companion key `otlp_headers` uses the standard `key1=value1,key2=value2` format.

```json
"otlp_endpoint": "https://otel-collector.your-domain.com",
"otlp_headers": "Authorization=Bearer <collector-token>"
```